Before merging a single change, the founder of a sheet-music marketplace updates next year's budget with "Claude API costs down 40%". The figure came from a ranked list of cost levers that her developer sized using usage logs and Anthropic's published expectations.

Those figures are savings ceilings, estimates of the most each lever could save. They are planning numbers that decide which levers deserve testing, and they are not results. Anthropic's published measurements give direction and rough size without guaranteeing anything for a particular project. Results come only from validation runs on the marketplace's own workload: establish a baseline, apply one change at a time against an eval, then keep or revert it. Each run spends real API money and needs approval first. An estimate and a measurement must not look the same in a report, so the 40% stays marked as an estimated ceiling until measured.